**`builtinBrowserEnabled` and its domain keys**

`builtinBrowserEnabled` offers a built-in browser in Cowork and Code sessions of Claude Desktop. It was added for third-party (3P) deployments in v2.2553.0 (2026-09-17). Three companion keys arrived with it to control which sites Claude may open in that browser:

- `builtinBrowserDefaultDomainPolicy`
- `builtinBrowserAllowedDomains`
- `builtinBrowserBlockedDomains`